**Q: So anyone who uses Claude can add the Getty Images listing and start using it, right? No Getty plan needed?**

No, a Getty Images plan is a precondition. The Claude marketplace listing for the Getty Images MCP server, which brings image and video search and licensing into a Claude conversation, says that an existing Premium Access subscription or Editorial Subscription permission is required. Either one meets the requirement, and it has to be in place already. If you are unsure whether your account qualifies, or have other questions about the requirement, the listing directs you to your Getty Images representative.